The `/matter-intake` skill belongs to the litigation-legal plugin in Anthropic's claude-for-legal GitHub repository, a plugin built for in-house counsel who manage a portfolio of litigation matters. For each new matter it takes in, the skill appends one structured YAML row, following the log's schema, to the plugin's matter log at this path:

```
~/.claude/plugins/config/claude-for-legal/litigation-legal/matters/_log.yaml
```

That row is one of three outputs of an intake. The other two are the matter's narrative file, `matter.md`, and its event record, `history.md`.